`$0.000` repeated through an entire perf column of the Eval table, in the claude-api skill's full eval viewer, means the eval runner never emitted that field. A column filled with `0` means the same. Every perf column should hold non-trivial values. Above that table is the metric panel, which should read cleanly with no explanation; where a metric id is cryptic, give the metric a `label`.